**Claude Code in VS Code says my settings file is empty. Should I start editing it right away?**

Wait before touching it. The full message is:

```
Settings file is empty, and another program may still be writing it: <path>
```

Here `<path>` is the settings file in question. Since another program may be partway through writing it, the first step is to try again in a minute.

If the message repeats after that, put this in the file at that path:

```json
{}
```

The order matters: retry after a minute first, and add `{}` only when Claude Code shows the message again.